A security team deciding which findings to handle first needs them ordered by the risk they pose in its own environment. In the Checkmarx application security platform, every finding is ranked by that real-world risk, which gives the team a prioritized list of attackable vulnerabilities to work through. Checkmarx's listing on the Claude Marketplace assigns this job to a Claude-powered agent called Triage Assist.